To find the certificates of an MCP tunnel stack that Argo CD deploys in Claude Enterprise, look for the Secret whose name matches the Application. The part of the stack that stores them there is the setup component. Argo CD triggers it on every full sync, unless you use your own server certificate or have set `setup.skip` to `true`.